`CLAUDE_CODE_ARTIFACT_COMMENTS`, an environment variable in Claude Code v2.1.221 or later, turns off artifact comment handling when its value is `0`. Two things stop: Claude Code no longer watches for comments on an artifact, and the `Artifact` tool no longer reads them or replies to them. If `CLAUDE_CODE_DISABLE_NONESSENTIAL_TRAFFIC` has already turned artifacts off, the variable has no effect.

```bash
export CLAUDE_CODE_ARTIFACT_COMMENTS=0
claude
```